**Decision guide: switching to Claude Opus 5.6 with zero data retention**

These questions help a team decide what to do before pointing its requests at `claude-opus-5-6`, the model ID for Claude Opus 5.6. They follow Anthropic's changelog entry of Dec 21, 2026.

**1. Does the access route change the default?**
It does not. Anthropic announced that Claude Opus 5.6 requires data retention by default whether a customer reaches the model through a cloud provider or gets it directly from Anthropic.

**2. Do you have zero data retention (ZDR)?**
If you do, Anthropic advises finding out whether you are eligible to keep ZDR, and doing so before you switch to Claude Opus 5.6. The reason is the model's default, which calls for data retention.

**3. Are you eligible to use ZDR with Claude Opus 5.6?**

- **Not eligible, on the Claude API:** your requests to Claude Opus 5.6 return an error. They keep returning an error until you turn data retention on.
- **Eligible:** the error Anthropic describes is tied to having ZDR without eligibility for this model, so that condition does not describe you.

**A sample case.** Suppose a team with ZDR changes the model in its Claude API requests to `claude-opus-5-6` without checking eligibility, and the team is not eligible to use ZDR with that model. Its requests come back as errors, and by Anthropic's account this lasts until the team turns retention on. Checking eligibility first, as Anthropic recommends, would have shown the team this requirement ahead of the switch.